Claude Models on Google Cloud (Anthropic managed) and Claude Platform on AWS share a rate limit and a header rule for message reads in the Safety Cases API (beta). The organization can send 40 message reads per minute, and reads past that number return a 429 error. The `anthropic-user-profile-id` header has to be left out, because any read that includes it fails.